**Apparent results and verified results in Fusion**

Several Fusion signals look like answers but leave something unchecked. The CAD adapter reference of the Claude for Manufacturing plugin pairs each with a further step.

| What a script might trust | The problem the reference reports | What to do instead |
|---|---|---|
| The return of `generateToolpath` | The future is unreliable | Poll `op.isGenerating` and `op.hasToolpath` |
| A toolpath present after a parameter edit | The edit does not invalidate the old path, which is read as new | Call `clearToolpath` before regenerating |
| Flute count set through operation parameters | The change fails silently | Set it through `op.tool`, which resets feeds; tool first, feeds last, read both back |
| `isToolpathValid` | It says the path can be cut, not that it cuts the right place | Test the path's points against the operation's intent |
| `getMachiningTime` | It gives cycle time per operation but ignores the tool-change time supplied | Add tool changes separately |

The geometric test exists because a path reported valid has cut the wrong region of a part. A profile's points should lie outside the boss, a pocket's inside the pocket boundary, and a bore's within the hole radius. For each operation, the record states the points read, the number meeting the intent, and pass or fail.

Design variants have a comparable gate. After a parameter change, the regeneration test is the `healthState` of each timeline item, and a single item that is not healthy makes the variant a failed one.

The two failures are treated alike in that neither yields a number. A failed variant is recorded as failed and never measured, and a failed operation is fixed or dropped and never timed.